**Briefing: the Claude Corps Cohort 2 host webinar**

"Claude Corps Cohort 2: How to Become a Host Organization" is a webinar for organizations that applied to host Claude Corps fellows. It is available on demand. Three organizations present it together: Anthropic, CodePath and Social Finance. Their walkthrough takes applicants through four subjects: the Cohort 2 timeline, the revised intake interview process, how selection and matching work, and what the agreements and grants involve.

*Speakers.* The featured speakers are Christian McIntire, who works in Customer Success at Anthropic; Chris Coleman, Chief Product Officer of CodePath; and Jake Edwards, Managing Director, Impact Investments, at Social Finance.

*Selection and matching.* Host organizations in Cohort 2 go through a process in which they meet fellows and are matched with them. The webinar explains how those decisions are made and when.

*Contracts and grants.* A Claude Corps host organization signs agreements with CodePath and with Social Finance, two of the three presenting organizations. One part of the webinar deals with these contracts and grants, setting out what a host signs and at what point.

*Format.* The live event was offered in two sessions, and both covered the same content. It included an open Q&A for questions about hosting, intake, matching and contracts. A recording was promised to everyone who registered.